Median reply length belongs beside the cost figure whenever a Claude app's spending falls after a limit on answer length is added to the prompt. The money is saved by saying less, which may affect the quality of replies, and that exchange should be surfaced to the person who decides on the change. Instructions that work this way are called brevity caps.